**I've been avoiding the Fin support bot because I'm close to my Claude limit and assumed those messages count. Do they?**

They don't. Fin is Anthropic's AI support bot, the one you chat with in the support messenger, and conversations with it have no impact on your Claude usage limits or spend limits. You can ask it questions without using up any of your allowance.

To start, log in to your Claude or Claude Console account, click your initials or name in the lower left corner, and select "Get help." Fin is available to Free, Pro, Max, Team and Enterprise users, as well as to members of Console organizations.